**Checking my understanding: the clinical-trial-protocol skill wants full source data verification only on the critical data, not on every field. Correct?**

Yes. Source data verification (SDV) is the step in which a monitor compares data in the electronic case report form (eCRF) to the source documents, checking accuracy, completeness and consistency. The clinical-trial-protocol skill in Anthropic's anthropics/life-sciences repository calls for 100% SDV of key data points, which it lists as the primary endpoint, serious adverse events (SAEs), eligibility and informed consent. Other data points get targeted SDV, carried out on a sample of participants rather than on everyone enrolled.